# Version planner: Code session behavior by Claude Desktop release

Several behaviors of Code sessions in Claude Desktop on 3P depend on the installed version, so compare your devices against this table before relying on one.

| Version or later | Behavior |
| - | - |
| 5.1231.0 | Tokens from subagents and from conversation compaction count toward the `inferenceMaxTokensPerWindow` budget. |
| 6.6395.0 | That budget also counts Claude Code's built-in safety check in **Auto mode** and responses that users stop partway. |
| 19.56994.0 | The `strictPluginOnlyCustomization` key, when its list holds `"mcp"`, sets Claude Code's setting of the same name to `["mcp"]` as managed policy. |
| 20.12914.0 | `mcpWriteToolsAlwaysAllowEnabled` applies in local Code sessions to the built-in Microsoft 365 connector's write tools. |
| 20.24353.0 | **Always allow** is kept on an SSH host for the Microsoft 365 write tools that offer that choice. |
| 20.24353.0 | Claude can check which `managedMcpServers` servers work, reconnect one that failed, and turn one on or off for the user. |

Three rows need a caveat.

**Strict customization.** Update every device to 19.56994.0 or later before setting the key, because on an earlier version it can turn off other settings. As managed policy, it overrides user and project settings, and a separately deployed Claude Code policy can replace it.

**Write tools.** `mcpWriteToolsAlwaysAllowEnabled` doesn't apply to most tools in local Code sessions, and the 20.12914.0 row extends it there to the Microsoft 365 write tools.

**Server control.** Whether Claude asks before turning a server on or off depends on the permission mode. It asks the user first unless the session is in **Auto mode** or bypass permissions mode.